Two kinds of outbound HTTPS destination matter for an authorization server that serves a tunneled MCP server. The first is the issuer that signs identity assertions and supplies the keys for checking them: `identity.anthropic.com`, or the identity provider. The second is `claude.ai`, needed only when the server relies on Claude's Client ID Metadata Document. Allowing this traffic is one of the changes required to use Enterprise Managed Auth behind an MCP tunnel, so that Claude can connect users on Team and Enterprise plans without OAuth consent.